**The schema that goes out isn't identical to the one I handed to `jsonSchemaOutputFormat()`. Is there an off switch? (Claude TypeScript SDK)**

There is. This structured outputs helper, which lets `client.messages.parse()` take a plain JSON schema, transforms the schema by default, in the same way as `zodOutputFormat()`. Passing `{ transform: false }` as the second argument sends it unchanged:

```typescript
import { jsonSchemaOutputFormat } from "@anthropic-ai/sdk/helpers/json-schema";

const format = jsonSchemaOutputFormat(
  {
    type: "object",
    properties: { city: { type: "string" } },
    required: ["city"],
    additionalProperties: false
  } as const,
  { transform: false }
);
```

Use the result as `output_config.format`. Because the Claude API now receives exactly what you wrote, the schema has to meet its rules: set `additionalProperties` to `false` on every object, remove unsupported features, which return a 400 error, and remove keywords outside JSON Schema, such as OpenAPI's `nullable`.